An open-source maintainer wants review feedback on a notebook to show up where the contributor proposed the change, so that she doesn't have to copy it there by hand. The `notebook-review` command in Anthropic's anthropics/claude-cookbooks repository, which has Claude review Jupyter notebooks and Python scripts, ends with an instruction marked IMPORTANT about where the review goes. Claude is told to post it as a comment on the pull request, using this command:

```bash
gh pr comment $PR_NUMBER --body "your review"
```

Here `$PR_NUMBER` stands for the number of the pull request, and the text after `--body` is the review itself. The file that defines the command, `.claude/commands/notebook-review.md`, also includes `Bash(gh pr comment:*)` in its `allowed-tools` field, the list of tools the command permits, so the posting step is among the allowed actions.